Direct string comparison works badly on lists. An LLM asked for every repository whose primary language is Python might give the names in any sequence, and might write them as a JSON array, separate them with commas, or put them on separate lines. A better test question asks for a specific aggregate (a count) or a superlative (the one with the most stars). This advice comes from the MCP Server Evaluation Guide in Anthropic's mcp-builder skill, which presents the list question as a poor example titled "Ambiguous answer format" for evaluations of how well an LLM uses an MCP server's tools.